The Word path of the `k12-lesson-plan-creation` skill (anthropics/k12-teacher-skills), which renders the `lesson.json` content file block by block into Word documents, limits a `paragraph` or `labeled` block to 3 sentences. Longer text is split, bulleted or tabled. Section titles are heading blocks (`h2`/`h3`), not bold paragraphs. Parallel variants such as per-group supports, per-phase differentiation or tiered look-fors go in one `table` block, with phases or features as rows, variants as columns, and about 25 words or fewer per cell.